**`after_id` and `before_id` in List Users (Claude API)**

`after_id` and `before_id` are the pagination cursors of List Users, the Claude API endpoint `GET /v1/organizations/users` for listing an organization's members. A cursor here is the ID of an object that marks a position in the results. With `after_id`, the response holds the page immediately after that object; with `before_id`, it holds the page immediately before. Both are optional strings.

```bash
curl "https://api.anthropic.com/v1/organizations/users?after_id=user_01WxYzAbCdEfGhJkMnPqRsTu" \
    -H 'anthropic-version: 2026-10-21' \
    -H "Authorization: Bearer $ANTHROPIC_API_KEY"
```